**What Anthropic's MCP file upload samples cover**

Anthropic's TypeScript and Python samples for receiving files from Claude do four things. They advertise the experimental extension `io.modelcontextprotocol/files`, require sign-in, read what a call declares, and answer the first call of an upload. The first call is the one that the server answers with a place for Claude to send the file. The samples omit the server's other tools and the handling of empty files. They also omit checks of the user's permissions, the quota, the file type, and the size.